**The `font-size` line in the Claude button's CSS**

The `font-size` line, `0.875rem` by default, controls how large a Claude button is. This applies to both the sign-in and the Linked billing button of Claude Platform OAuth (beta). It is the only line to edit when resizing, and the size inside the `font` line stays as it is. Scalable sizes are written as `calc(Nem / 14)`, where N is the size in pixels when the text is 14 pixels.

```css
min-height: calc(40em / 14);
font: 500 0.875rem/1.4286 ui-sans-serif, system-ui, -apple-system, "Segoe UI",
  Roboto, "Helvetica Neue", Arial, sans-serif; /* leave unchanged */
font-size: 0.875rem; /* change this to resize */
```